**I've always assumed a manual sign-off on every patch is the safe choice. Would Anthropic's security guidance agree?**

Not as a blanket rule. Anthropic's post "Preparing your security program for AI-accelerated offense" recommends automating patch deployment and reboots, on one condition: the risk of an automated update causing an outage has to be acceptable. Its reasoning is that manual approval steps add delay, and that delay is now the primary risk. On the practical side, Anthropic notes that most cloud and OS vendors already ship patch automation, and that enabling it is often a simple configuration change.